A nightly Go job writes product descriptions for an online furniture shop, reading Claude's reply as it arrives. The job's loop ends, the job saves whatever it has and reports success. The maintainer realizes that nothing in the code distinguishes a clean finish from a failure partway through.

The missing step is `stream.Err()` in the Anthropic Go SDK. A stream opened with `client.Messages.NewStreaming` is read with a `stream.Next()` loop, and once that loop ends, `stream.Err()` is where stream errors are checked.

```go
// params is an anthropic.MessageNewParams
stream := client.Messages.NewStreaming(ctx, params)
defer stream.Close()

for stream.Next() {
    event := stream.Current()
    _ = event // handle the event here
}
if err := stream.Err(); err != nil {
    log.Fatal(err)
}
```

The check sits after the loop's closing brace. The maintainer moves the code that saves the description below it, so a non-nil error stops the job before anything is written.